**Substeps in a prompt for Claude**

Substeps are the smaller parts that make up a larger task. A complex request to Claude should be broken down into substeps in the prompt, which is one of the principles for getting a helpful answer. As an example, a request to turn meeting notes into a plan can be written as three parts: list the decisions made, identify the open tasks, and draft a short summary for the team.